**Unknown fields under `relevance`**

Unknown fields under `relevance` and `relevance.signals` in a `marketplace.json` plugin entry are ignored by Claude Code at load time. The `relevance` object defines when Claude Code suggests a plugin, and `signals` holds its matchers. Because unrecognized keys are skipped, an older Claude Code client still loads a marketplace that uses relevance fields it doesn't know. This tolerance covers only unrecognized fields: a recognized field with a value over its limit invalidates the whole plugin entry.